**Seeing which devices became trusted on an account**

Users can confirm their identity for sensitive actions with trusted devices, and the Claude Compliance API records the enrollment of such a device on an account. In the feed at `GET /v1/compliance/activities`, the enrollment entry names the device in `trusted_device_id`, an identifier that looks like "tdev_...". It also reports the identity check in `enrollment_method` and the client kind in `platform`. To list only these entries, set `activity_types[]` to `trusted_device_enrolled`.